**Worked example: pricing a Claude Opus 4.7 job three ways**

A team plans a job on Claude Opus 4.7 that sends 10 million input tokens and generates 2 million output tokens. Prices are quoted per MTok, meaning per million tokens.

*Base rates.* Opus 4.7 charges $5 / MTok for input and $25 / MTok for output. Input comes to 10 × $5 = $50 and output to 2 × $25 = $50, for a total of $100.

*Batch API.* Requests sent through the Batch API receive a 50% discount on input and on output. The same job then costs $25 + $25 = $50.

*Prompt caching.* With prompt caching, prompt content is written to a cache and read back later at a different rate. On Opus 4.7 a 5-minute cache write is $6.25 / MTok, a 1-hour cache write is $10 / MTok, and a cache read is $0.50 / MTok, or 10% of the base input price. Suppose that, outside the Batch API, 1 million of the input tokens are 5-minute cache writes, 8 million are cache reads, and 1 million are ordinary input. Input costs $6.25 + $4 + $5 = $15.25 rather than $50, and output stays at $50, for a total of $65.25.

For comparison, Claude Opus 5.6 lists $4 / $20 per MTok for input and output. At base rates the job would cost $40 + $40 = $80 there, assuming identical token counts, against $100 on Opus 4.7.